**Rollout checklist: adding an AWS KMS key on Claude Enterprise**

Claude Enterprise applies a customer-managed encryption key (CMEK) to the whole organization and accepts a single key. This checklist is for the Owner or Primary Owner who adds it.

**Decide first**

- Accept that the change is permanent. After the key is added, it can't be removed from the organization or replaced.
- Expect some features to turn off or change for every user. If you want a trial, run it in a separate organization.

**Add the key**

- In claude.ai, open **Data and privacy** under **Organization settings** (`https://claude.ai/admin-settings/data-privacy-controls`) and locate **Encryption keys**.
- Click **Add key**, fill in a **Display name**, and choose **AWS KMS**.
- Tick the checkbox confirming that you have read the CMEK documentation, then click **Continue**.
- Confirm that your AWS key policy contains the **Organization ID for the key policy** that the dialog box displays.
- Put the key's ARN in **KMS key ARN** and click **Add**.

**Read the result**

- Allow up to 30 seconds for the check.
- If you see **Encryption key configured.**, click **Done**.
- If you see **The encryption key couldn’t be added.**, find the cause and try again.

**Follow up**

- The key protects data that is written from that point onward.
- Let your users know which features changed.